`-32603` (Internal error) is the JSON-RPC code that receivers MUST use for internal errors under SEP-1686, the Model Context Protocol Tasks proposal created 2025-10-20. A receiver is the party that accepts a task-augmented request and runs the task. The other listed protocol error cases, such as an unknown `taskId`, use `-32602`. For any protocol error, receivers SHOULD also supply an informative message describing the cause. SEP-1686 is a historical record of the experimental tasks feature shipped in the `2025-11-25` specification.